**Our product changed. Is it time to add a verbatim messaging tool?**

*Until now our Claude Fable 5 agent just reported "working on step three" style progress. Next release, users can chat with it while it runs.*

Yes, that change is the trigger. For routine progress narration, the model's own summaries are typically adequate, so you weren't missing much. Once the experience depends on direct user interaction or word-for-word content in the middle of a task, add `send_to_user`, a client-side tool whose input your UI displays as is.

Ship it together with a system prompt instruction, because Claude Fable 5 rarely calls the tool without one:

```text
Between tool calls, when you have content the user must read verbatim (a partial deliverable, a direct answer to their question), call the send_to_user tool with that content. Use send_to_user only for user-facing content, not for narration or reasoning.
```